Member roles such as **Owner**, and custom role settings such as **Can view** and **Can manage**, control what a person can do on the Security posture page in claude.ai. They are not consulted by the Compliance API, which answers a call without checking any member's access to that page. The page's on or off state does matter, though: while it is off, the Compliance API's Security posture endpoint returns 404 for the organization.